A code-review bot for a mobile game studio receives a comment from an engineer: "Review the auth module". The Go developer tries to hand that bare string to the running session and finds no field for it at the top level of the request.

Claude Managed Agents (beta) expects the text wrapped as a user message event. A session is a run started from an existing agent. In the Go SDK, the event passed to `Sessions.Events.Send` sets `OfUserMessage`, whose `Content` is a slice of content unions, and the text sits in an `OfText` block:

```go
_, err = client.Beta.Sessions.Events.Send(ctx, session.ID, anthropic.BetaSessionEventSendParams{
    Events: []anthropic.BetaManagedAgentsEventParamsUnion{{
        OfUserMessage: &anthropic.BetaManagedAgentsUserMessageEventParams{
            Content: []anthropic.BetaManagedAgentsUserMessageEventParamsContentUnion{{
                OfText: &anthropic.BetaManagedAgentsTextBlockParam{
                    Text: "Review the auth module",
                },
            }},
        },
    }},
})
if err != nil {
    panic(err)
}
```

`Text` takes a plain Go string, while `OfUserMessage` and `OfText` each take a pointer to their params struct.